Protocol research cannot go ahead by any alternative route when the MCP server is missing, because the server is mandatory for that work. The problem surfaces in Step 1, where an error appears with instructions for installation. Once the server has been installed, the user may try again. This is the "MCP Server Unavailable" error case defined by the clinical-trial-protocol-skill in Anthropic's anthropics/life-sciences repository.